**Q: Earnings-reviewer plugin, detailed estimates table: which years, which lines?**

At least the current year and the next year, according to the report template of the earnings-analysis skill in Anthropic's financial-services repository. The current year has columns for the old estimate, the new estimate and the change, while the next year shows only the new estimate. In the template those years are FY2024E and FY2025E, where E marks an estimate.

The table, headed DETAILED ESTIMATE UPDATES, covers revenue with a segment breakdown, gross profit and gross margin, EBITDA and EBITDA margin, operating income and operating margin, net income, adjusted EPS and GAAP EPS. It closes with two valuation multiples, P/E and EV/EBITDA.